**Reporting options in Claude's Small Business plugin: which skill for a custom report, which for recurring ones, which for a weekly overview?**

Three skills cover those needs. `report-builder` builds a report you describe in plain English, from any data source, and saves it so you can rerun it anytime. `/report-pack` runs your saved reports on a schedule and adds a quick business snapshot for context, by running `report-builder` and `business-pulse`. `/monday-brief` is the weekly overview in the Small Business plugin: one page to start the week with cash, sales, pipeline, your calendar and the one thing that most needs you. It runs `business-pulse` and `report-builder`.